How many genes should go into the model? An immunologist with a filtered single-cell dataset is unsure whether to keep them all or cut the list down. According to the data preparation reference in the scvi-tools skill of Anthropic's Bio-Research plugin, scvi-tools works best with 1,500–5,000 highly variable genes (HVGs). The reference's examples pick a number inside that range, passing `n_top_genes=2000` to scanpy's `sc.pp.highly_variable_genes`. After selection, the AnnData object is subset to the genes flagged in `adata.var['highly_variable']`. The code below shows the reference's multi-batch selection call followed by the subsetting step.

```python
sc.pp.highly_variable_genes(
    adata,
    n_top_genes=2000,
    flavor="seurat_v3",
    batch_key="batch",
    layer="counts"
)

adata = adata[:, adata.var['highly_variable']].copy()
print(f"After HVG selection: {adata.shape}")
```